**My hillclimb eval set has more examples than the `n` in my paired delta. Is that a bug? And what flips `significant` to true?**

A smaller `n` can be correct. In the hillclimb state schema (v2), which describes the `state.json` behind the eval report, a `PairedDelta` is a per-case comparison between two variants. Its `n` counts only the cases present in both variants, so a case that one variant lacks does not contribute.

The boolean `significant` is true when the confidence interval, bounded by `ci_lo` and `ci_hi`, excludes zero. If zero falls inside that interval, it is false. The report renderer uses `significant` to gate the heat-tinting of cells, leaving within-noise results neutral.